**Contributor (MCP Contributor Ladder)**

Contributor is the entry-level role on the contributor ladder of the Model Context Protocol (MCP) project, defined in SEP-2148, a Specification Enhancement Proposal of type Process that was created on 2026-01-15 and has reached Final status. The role covers anyone who has contributed to MCP in any form, and it has no formal requirements. Opening issues or discussions counts, as does submitting pull requests, participating in working group discussions, improving documentation, or helping other community members. The status applies immediately, with no minimum period of participation.